**Just give me a prompt that works for a legal research memo in Claude Cowork.**

With a working folder selected that contains the research request, the relevant facts and a prior memo in your house format, copy in this prompt:

```
Research this question. Surface the relevant case law and regulatory guidance via Thomson Reuters and draft a research memo: question presented, short answer, the discussion grouped by authority, and a list of open issues. Cite every proposition to the source you relied on.
```

It names the research source, dictates the memo's four parts and requires a citation for each proposition. The CoCounsel Legal (Thomson Reuters) connector surfaces the case law and guidance. The prompt works without the Litigation Legal plugin.